**What Anthropic stopped billing on August 7**

August 7 is the date from which Anthropic stopped charging Claude Code users on Pro, Max, and Team plans for one kind of token use. The tokens in question are a small extra amount spent on each tool call. They are used by the classifier in auto mode, a Claude Code session mode. Anthropic's changelog names only those three plans when it describes the end of the charge for this classifier overhead.